Questions about a whole stream of alerts and reports of a customer's problem are two kinds of Slack request that reach the same place. A person wondering about the feed might ask "@Claude is this channel too noisy?", "@Claude which of these alerts matter?" or "@Claude did we miss anything overnight?". Someone relaying a customer issue might write "@Claude support escalated this ticket <link> — what went wrong?". In the claude-tag-oncall plugin, both kinds are handled by `incident-investigate`.